Every token that Claude processes counts when a paid plan subscriber (Pro, Max, or Ultra) is working on usage credits, not just the text typed into the chat. A document that was stored earlier and is then used in a conversation becomes part of that conversation's context, so credits apply to it too. Documents kept in Claude project files are treated this way.